To build a dashboard on Qlik Cloud data from within Claude, a user creates sheets, charts and KPIs, meaning key performance indicators. The same user can also query the data and filter it by writing in natural language. Both abilities are offered by the Claude Marketplace listing named Qlik, which links Claude to the user's Qlik Cloud tenant.